A freelancer inherits an iPhone app for a cooking school and is asked to add Zoom sessions. The previous developer's handover notes say to keep an Apple build option enabled, and he wonders whether Zoom's library will work with it.

The option in the notes is iOS Bitcode. According to the SDK Size Optimization guide in the Zoom plugin, part of Anthropic's `knowledge-work-plugins` GitHub repository, the Zoom SDK does not support Bitcode because of internal dependencies. The guide adds that Apple no longer requires Bitcode (Xcode 15+), so on Xcode 15 or later the missing support does not conflict with an Apple requirement.

For reducing size on iOS, the guide points instead to App Thinning, in which the App Store automatically delivers only the architecture slice each device needs, with no manual configuration.